**Q: A recruiter friend mentioned something called Lusha Talent Sourcing for Claude. What is it, and what is it supposed to do?**

Lusha Talent Sourcing is a plugin listed in the Claude marketplace on claude.com, at https://claude.com/marketplace/plugins/lusha-talent-sourcing. Its listing describes the purpose in one line: "Find best-fit talent, get verified contact details, and see who may be open to a move." That makes three claimed uses: identifying people who fit a position, obtaining verified contact details, and spotting possible movers. The third claim is worded with "may," so the listing presents openness to a move as a possibility. The marketplace page offers an "Add to Claude" link and shows what the plugin includes, which is one connector and three skills.